**Protecting an authorization code from an attacker**

An attacker who gets hold of the authorization code in an authorization response can try to redeem it for an access token. The Model Context Protocol (MCP), in specification version 2026-07-28, counters interception and injection of codes by having the client generate a secret pair, a verifier and a challenge, which limits the code exchange to whoever made the original request. This technique is PKCE. Implementing it per OAuth 2.1 Section 7.5.2 is a MUST for MCP clients, as is confirming support for it before authorization goes ahead.